Controlling how Claude Code behaves does not require changing the tool. A script on the user's machine can read details of a session event from stdin, then answer by setting an exit code and writing to stdout. The script runs locally and holds the same permissions as the user. This stdin-in, exit-code-and-stdout-out exchange is how hooks work, hooks being the custom commands that Claude Code runs automatically when a chosen event takes place.